**Q: What will the output look like if I run /roadmap-update from Anthropic's product-management plugin? I'd like to know which status words it uses before I paste anything into our planning doc.**

The roadmap-update skill tells Claude to use a clear, scannable format and notes that tables work well for roadmap items. Status is shown with text labels, and the skill's output format specifies five of them:

- **Done**
- **On Track**
- **At Risk**
- **Blocked**
- **Not Started**

Tables are suggested as a good fit for listing items, while the general requirement is that the result be easy to scan. Those five labels are the vocabulary to expect when you match the output to your planning doc.